**The `/claude-api` prompt for CMEK on Google Cloud KMS**

`/claude-api`, followed by a plain request, is how Claude Code is asked to set up a customer-managed encryption key (CMEK) with Google Cloud KMS. CMEK setup involves creating a Cloud KMS key, giving Anthropic access to it and putting it to use in Claude. The prompt to enter in Claude Code is:

```text
/claude-api help me configure a customer-managed encryption key with Google Cloud KMS
```